# A biologic's sequence through the clinical-trial-protocol skill's research step

This is the order in which Anthropic's clinical-trial-protocol skill (anthropics/healthcare on GitHub) has Claude work once an intervention has been routed to the BLA (biologics license application) track.

**Stage 1: class research (Step 2B.3d).** Claude queries the Purple Book and CBER guidance for the biologic's class. It looks for similar approved biologics in that therapeutic class, the immunogenicity assessment approaches they used, and considerations about manufacturing and CMC complexity. Biosimilar development pathways are gathered when a reference product exists.

**Stage 2: data expectations.** The skill describes BLA clinical data as similar to what an NDA (new drug application) needs. It calls potency assays critical, expects immunogenicity monitoring across all of development and a demonstration of manufacturing consistency, and notes that post-market safety studies (REMS) may be required.

**Stage 3: clinical hold risk (Step 2B.4).** Under 21 CFR 312.42, five findings rate as high risk: a novel mechanism with limited precedent, preclinical toxicology signals left unresolved, animal studies inadequate for the proposed dose or duration, CMC concerns about manufacturing, stability or quality, and a design with unsafe dose escalation or inadequate monitoring. Enrolling vulnerable, pediatric or critically ill patients rates moderate-to-high.

**Stage 4: similar trials (Step 3).** Two tools on the ClinicalTrials.gov MCP Server come into use. `search_clinical_trials` accepts condition, intervention, sponsor, location, status, phase and max_results. Status can be "recruiting", "active", "completed" or "all", phase runs from "1" to "4", and max_results defaults to 25 with a ceiling of 100. `get_trial_details` takes an nct_id and returns that trial's eligibility, outcomes, design and contacts.

Findings are later written to `waypoints/01_clinical_research_summary.json`. They support a preliminary protocol, not an official FDA or IRB determination.